On his first day preparing a fresh Linux machine, a systems administrator is told that the team's Zoom-based app needs the right sound software before it can capture audio. He wants the exact commands so that he can add them to the provisioning notes.

The software is PulseAudio. The Linux PulseAudio guide in the Zoom plugin (partner-built/zoom-plugin in anthropics/knowledge-work-plugins) says the Zoom Video SDK for Linux needs it for raw audio functions, and installs it in two steps: first refresh the package lists, then install the package.

```bash
sudo apt update
sudo apt install -y pulseaudio
```

Both commands run with `sudo`. After this installation step, the guide goes on to configuration, which covers a Zoom config file and starting PulseAudio if it is not running.